Two agents, an environment and a vault make up the Claude Managed Agents resources behind the claude-quickstarts version of the road trip planner. All of them are described in YAML, and those definitions are kept under `agents/`. Turning the YAML definitions into created resources is the job of the `ant` CLI together with a shell script in that same directory:

```
./agents/setup.sh
```